**Displaying an answer when the response holds mixed blocks**

A chat interface needs a plain string to show, but a Claude Messages API response made with the beta `compact_20260112` edit (threshold compaction, the automatic summarizing of older context) may contain blocks of more than one type, such as a `compaction` summary next to the reply. Selecting by type handles this. The Python function below walks the content list, returns the first text block's text, and falls back to an empty string if no text block exists.

```python
def reply_text(response) -> str:
    return next((block.text for block in response.content if block.type == "text"), "")
```